Someone signing up for the Claude Console may wonder why their company's organization isn't offered as something to join. One possible reason is that no Admin has enabled the capability yet, since it is unavailable until an Admin does so. Another is the account type: individual accounts are not covered, only organization accounts. These are conditions of organization discovery, the feature for finding an existing Console organization with a business email address. Having single sign-on (SSO) enabled also rules it out.